**After a mid-stream model handover, which blocks are my job to drop?**

*We have a TypeScript app on `betaRefusalFallbackMiddleware()` and a small PHP one. I believed the Claude SDKs sanitized the whole turn.*

Only partly. The client-side fallback middleware (beta) always removes `fallback` blocks, the markers of a handover after a refusal, before sending history. In TypeScript, as in Python and Ruby, it removes nothing else from that turn. After a fallback partway through a stream, leave these out yourself where they come before the last `fallback` block: thinking blocks, `connector_text`, `tool_use`, and any `server_tool_use` with no result.

PHP's `RefusalFallbackMiddleware` does a little more. It drops unanswered `tool_use` blocks, and only on streaming requests. The other blocks remain your job there as well. The full cleanup exists in C#, Go, and Java.